# Worked example: a Linked billing refresh that survives a 500

This trace follows Anthropic's Python refresh sample for Linked billing (Claude Platform OAuth, beta), where each linked customer has an OAuth access token that can bill only that customer. A scheduler calls `refresh_connection(connection_id)`.

**First call: 14 minutes left.** That exceeds `REFRESH_MARGIN_SECONDS = 600`, so the stored `(access_token, expires_at)` pair comes back with no network request. Only `force=True` would refresh this early.

**Second call: 9 minutes left.** The function marks the stored tokens on hold and records `issued_at = int(time.time())`. It posts JSON to `https://auth.claude.com/v1/oauth/token` with five fields:

* `grant_type`, set to `"refresh_token"`
* `refresh_token`, the stored token
* `client_id`, the app's `clid_...` ID
* `client_assertion_type`, set to `"urn:ietf:params:oauth:client-assertion-type:jwt-bearer"`
* `client_assertion`, the JWT that authenticates the app

**One second later: a `500`.** Every `5xx` counts as a lost refresh, one that might have taken effect. The only exception is a `503` that has both a `retry-after` header and `"type": "error"` at the top level of its JSON body.

**The second request.** One second is within `SECOND_REQUEST_DEADLINE_SECONDS = 4`, so the same request goes out once more. The deadline stays below the 10-second read timeout, which rules out resending a timed-out request.

**A `200` arrives.** The body supplies `access_token`, `refresh_token`, `expires_in` and `refresh_token_expires_in`. The function stores both tokens with `expires_at = issued_at + expires_in` and `refresh_expires_at = issued_at + refresh_token_expires_in`, in Unix seconds.

**Variations.** Had the `500` taken 6 seconds, nothing would be resent. Had the second request got no answer or any status but `200`, no third would follow. Both cases raise `RefreshOnHoldError` and leave the hold set.